**Q: I don't work in law or finance. I just write reports that run long and get too technical. Would Claude for Word help me, or is it only for contracts and memos?**

It handles ordinary writing too. General document editing is one of the example use cases for Claude for Word, Anthropic's Microsoft Word add-in, and it covers prompts that tighten or restructure prose. For a wordy passage, ask "Tighten section 4 and drop the passive voice." For text that is too specialized for its readers, ask "Rewrite this for a non-technical audience."

When Claude edits selected text, it preserves the surrounding styles, numbering, and formatting. In tracked changes mode the rewrite appears as revisions, and you should review them before accepting.